Protected health information (PHI) includes any individually identifiable health information. When an organization handles it on the Claude API, zero data retention (ZDR) may look like the natural choice, but it is not needed. Anthropic has an arrangement whose privacy and security safeguards reach further than ZDR's: it relies on audit logging, access controls, and encryption for the whole lifecycle of the PHI, instead of requiring the data to be deleted immediately. That arrangement is called HIPAA readiness, and it is the one to use, with no ZDR added.